# Design note: how Claude for Government sessions end

A Claude for Government session, created by a sign-in from a browser or a Claude application, can run out on a timer or be ended early by someone's action.

## A cap that ignores activity

Besides the idle timeout, which expires a session after inactivity, an agency or organization can set a maximum session length. A session that reaches this length expires even under continuous use, and the browser tab or application prompts for a new sign-in. Sessions that expire under either timer are removed automatically from the **Sessions** tab in the web portal.

## Early endings

Ways a session can end early include these:

| Action | Taken by | Sessions ended |
|---|---|---|
| Signing a session out from the Sessions tab | User | The selected one |
| **Sign out** in the page footer | User | The one currently in use |
| Signing the user out everywhere | Administrator | All of them |
| Moving the user to another organization | Agency | Those the user already has |
| Deactivating the account or the organization | Administrator | All of them, invalidated immediately |

## How a remote sign-out reaches the other client

When a user signs out another session from the Sessions tab, Claude for Government does not push a live message to that browser or application. Enforcement comes at the next use: the client tries the revoked session, is refused, and asks for a new sign-in. One edge case remains, in that a request already in flight when the session was revoked may still finish. Nothing new can begin on that session.